**Four ways to get a dispatcher address change wrong**

These mistakes concern self-hosted Claude Managed Agents on Kubernetes, upgraded from release 0.16.0 or earlier, where traffic to the server passes through a proxy or firewall. The dispatcher is the component that manages sandboxes, and its `ANTHROPIC_BASE_URL` points at your server.

**Mistake 1: trusting an address because it redirects to the right place.** The new dispatcher won't follow a redirect. Put the server's final address in `ANTHROPIC_BASE_URL`. This is one of two network setups known to break requests to the new release; the other is a proxy or firewall that has rules for `/cma-onprem/` paths and none for `/cma-server/`.

**Mistake 2: editing the value on a live dispatcher.** A dispatcher whose proxy or `ANTHROPIC_BASE_URL` changes while it's running can delete sessions' files. Work through steps 1 to 3 of the "Stop running work" upgrade procedure first, which stops the dispatcher along with its sandboxes.

**Mistake 3: shutting down the servers too.** They stay running. Before going further, you read a session through the new proxy or address and continue only on a `200`.

**Mistake 4: restarting in the wrong order.** Once the new settings are in both releases' sandbox values files and have been applied with the running release's chart, the dispatchers come back first. Start the one for each environment with this command, replacing nothing but the namespace:

```bash
kubectl -n cma scale deployment cma-dispatcher --replicas=1
```

Your own workers and your clients start again only after that.